**Q: We use Claude via a cloud platform's client and stack several middlewares. Where in the chain should refusal fallback sit?**

**A:** Register the client-side refusal fallback middleware (beta) on the client. That way it receives the request before the cloud platform's client rewrites it.

Position relative to your own middleware matters too. When a refusal leads to a retry on a fallback model, that retry passes only through middleware registered after the fallback middleware. Anything registered earlier doesn't see it. Suppose you register a metrics middleware, then the fallback middleware, then a tracing middleware. The tracing middleware sees each retry, and the metrics middleware doesn't. Put whatever must run on retries later in the order.